A customer support automation sees occasional 400 errors when approving actions for its helper agents. The same code usually succeeds, and the IDs it sends come straight from the notice that a helper has paused.

Event order can explain this in Claude Managed Agents (beta, header `managed-agents-2026-04-01`). On the primary stream, the session-level event stream of a multiagent session, a subagent's `session.thread_status_idle` event lists pending calls in `stop_reason.event_ids`. That idle event can arrive before the `agent.tool_use`, `agent.mcp_tool_use`, or `agent.custom_tool_use` events it refers to. A `user.tool_confirmation` sent for a call whose event hasn't arrived yet can return a 400 error.

Code that approves immediately from the idle event's list is exposed to this timing. The fix is to answer each call whose `evaluated_permission` value is `ask` at the moment its own event appears on the primary stream.